**Where valid values for `organization_ids[]` come from**

Analytics API responses to a tenant usage key (beta, Claude for Government) carry an `organizations` list, and each entry has an `id`, as in this shortened one:

```json
{
  "id": "org_00000000-0000-0000-0000-000000000000",
  "name": "Field Services",
  "deactivated": false
}
```

Those `id` values are what belong in `organization_ids[]`, the parameter that reads only the named organizations. Switching to them is the remedy when a request fails with status 400 and says `organization_ids[] may only contain this tenant's organizations`.